Upgrades that developers can depend on are the goal behind how the official .NET client for Claude is versioned. Reaching that goal means treating backward compatibility as a serious matter, though not as an unconditional guarantee. A minor release may still alter undocumented internals incompatibly, or include a breaking change that most users by far are not expected to be affected by. Both the aim and these exceptions belong to the Anthropic C# SDK, the `Anthropic` NuGet package.